Every morning, Kwame opens Claude Code and finds his usage percentages missing from the bar at the bottom. They show up once Claude has answered something. A friend who copied his script never sees them at all, and both suspect a bug.

The explanation is in when Claude Code supplies the data. The status line script receives JSON session data on stdin, and the `rate_limits` object in it is only present for claude.ai Pro, Max, and Ultra subscribers, or behind a Claude apps gateway with spend limits. Even then it appears only after the first API response. Kwame's gap at startup is expected, and his friend should check whether either condition applies to his account. A script has to handle the absent fields gracefully, as this Node.js check does:

```javascript
const parts = [];
const fiveH = data.rate_limits?.five_hour?.used_percentage;
if (fiveH != null) parts.push(`5h: ${Math.round(fiveH)}%`);
```